Better PostgreSQL code from AI coding tools is the stated aim of one plugin in the Claude marketplace. Its listing tells users, "Give your agent Postgres skills and documentation," and claims that the plugin helps such tools write better code for PostgreSQL. The plugin is named pg-aiguide, and its page is at claude.com/marketplace/plugins/pg-aiguide.